**Q: Which project trackers can Anthropic's product-management plugin read from, and what does it use them for?**

Five project trackers are included as MCP connections (links to outside tools) in the product-management plugin from Anthropic's knowledge-work-plugins repository: Linear, Asana, monday.com, ClickUp, and Atlassian. That makes the project tracker category the one with the most included tools in the plugin's README.

The README gives these connections three purposes, which are roadmap integration, ticket context, and status tracking. It also recommends connecting project management tools, along with communication tools, for the best experience. If no tracker is connected, you provide that context manually. Teams whose tracker is not among Linear, Asana, monday.com, ClickUp, and Atlassian can check the plugin's CONNECTORS.md file, which lists alternative tools by category.